File access, network access, and launching programs each leave a trace when `claude plugin validate` inspects a Claude Code mod (a plugin whose code runs inside Claude Code). Starting programs under the user's identity shows up on a `calls:` line as `$.process.run`, `$.process.spawn`, or `$.process.open`, and a mod using the last of these gets `$.process.spawn` listed as well. Network requests show up as `$.http.fetch`. Reading and writing files, in any location the user has access to, show up as `$.fs.read` and `$.fs.write`.